**Could our Claude Enterprise MCP tunnel need a third relay host someday? I'd hate to find out from a pager alert.**

A hostname can be added, but Anthropic gives notice before it adds one. If you filter by exact hostname, that notice is your cue to update the rules.

You can avoid the update for relay hosts if your firewall supports wildcards. The tunnel client (`tunnel-client`) connects to `elm.relay.anthropic.com` and `maple.relay.anthropic.com` on 443 TCP. Allow `*.relay.anthropic.com` in place of those two names, and an added hostname under that pattern requires no firewall change. The wildcard replaces only the two tunnel client entries, so `api.anthropic.com`, which the setup component uses, still needs its own rule.